**Checking which workspaces a telemetry destination has**

To learn which workspaces belong to a telemetry destination, supply the destination's ID to GET /v1/organizations/telemetry_destinations/{destination_id}/workspaces. Each entry comes back in Anthropic's Python SDK as a `BetaTelemetryDestinationWorkspace`, held in a `SyncPageCursor`. The operation sits on the `workspaces` sub-resource under the organization's telemetry destinations, so with the SDK client `client` the beta call reads `client.beta.organization.telemetry_destinations.workspaces.list(destination_id, **params)`.

```python
destination_workspaces = (
    client.beta.organization.telemetry_destinations.workspaces.list(destination_id)
)
```